Order matters when cleaning up files that Claude gave a user in claude.ai: the file IDs must be gathered first and the chat deleted second. A deleted chat's surviving files cannot be looked up by chat through any Compliance API endpoint. While the chat is intact, a Claude Enterprise organization records every `claude_file_` ID found in `generated_files` and in the `files` field of assistant messages. Both come from Get chat messages, which omits them once the chat is deleted and may miss some remaining files even beforehand.